**Q: Which details is Claude told not to fill in on its own when icd10-cm-skill codes a note?**

Anthropic's icd10-cm-skill, part of the Claude for Healthcare plugin, tells Claude not to infer chronicity, severity grades, laterality, episode type or diabetes-complication links that the note doesn't state.

Ulcer coding shows how this works. An ICD-10-CM ulcer code with a severity character, such as L97.x1x "limited to breakdown of skin", requires the note to actually stage the depth of the ulcer. When the note doesn't stage it, the skill calls for unspecified severity, L97.x19. The instruction reflects the skill's broader rule of coding exactly what the note documents, never above it and never below it.